**How do I give my Python agent the same tools Claude Code has?**

*I'm new to the Agent SDK and don't want to list every tool by hand. Is there a shortcut?*

Yes. In the Python Agent SDK, pass the `claude_code` preset to the `tools` field of `ClaudeAgentOptions`, the dataclass that configures a query. That preset gives the session Claude Code's default tools.

```python
from claude_agent_sdk import ClaudeAgentOptions

options = ClaudeAgentOptions(
    tools={"type": "preset", "preset": "claude_code"},
)
```

The field's type is `list[str] | ToolsPreset | None`, so it accepts a list of strings, a preset dict like the one above, or `None`, which is the default. Keep it separate from `allowed_tools`, a different field that lists tools to auto-approve.